**Design note: an admin module for external storage and Google data controls in Rust**

This note describes a small module built on the Anthropic Rust SDK that wraps two organization resources, external storage and Google project data controls.

**Shared conventions.** Both resources hang off `client.beta().organization()`, the SDK's beta namespace for organization administration, as do invites, users, workspaces, service accounts and federation rule workspaces. Their endpoints fall under `/v1/organizations/`. Because every method takes one typed params struct and is awaited for its result, the wrapper can expose one function per SDK method.

**External storage.** The entry point is `client.beta().organization().external_storage()`, with six methods. Four return `BetaExternalStorage`:

- `create(ExternalStorageCreateParams)` sends `POST /v1/organizations/external_storage`.
- `retrieve(ExternalStorageRetrieveParams)` sends `GET /v1/organizations/external_storage/{external_storage_id}`.
- `update(ExternalStorageUpdateParams)` sends `POST /v1/organizations/external_storage/{external_storage_id}`.
- `activate(ExternalStorageActivateParams)` sends `POST /v1/organizations/external_storage/{external_storage_id}/activate`.

The other two need their own return handling. `list(ExternalStorageListParams)` calls `GET /v1/organizations/external_storage` and returns `Page<BetaExternalStorage>`. `delete(ExternalStorageDeleteParams)` calls `DELETE /v1/organizations/external_storage/{external_storage_id}` and returns `BetaDeletedExternalStorage`. Activation has a dedicated method and endpoint, so the wrapper keeps it apart from create and update.

**Google data controls.** The chain is longer: `client.beta().organization().providers().google().projects().data_controls()`. Only two methods exist, `retrieve(DataControlRetrieveParams)` for a GET and `update(DataControlUpdateParams)` for a POST. They share the path `/v1/organizations/providers/google/projects/{project_number}/data_controls` and the return type `BetaGoogleManagedProjectDataControls`. The module's configuration stores each project's `project_number`, since that value identifies the Google project in the path.